**Q: Getting rid of the stored secret in our workflows**

*We want a team's GitHub Actions runs to reach the Claude API with no saved key. What do I declare in Terraform?*

Five resources from the Anthropic Terraform provider work together. `anthropic_workspace` creates the team's workspace, and `anthropic_service_account` creates the identity the workflows act as. `anthropic_workspace_service_account` gives that account a role in the workspace. `anthropic_federation_issuer` points at GitHub's OIDC issuer, whose signing keys come from OIDC discovery. `anthropic_federation_rule` lets matching runs act as the account. The membership and issuer look like this:

```hcl
resource "anthropic_workspace_service_account" "ci" {
  workspace_id       = anthropic_workspace.research.id
  service_account_id = anthropic_service_account.ci.id
  workspace_role     = "workspace_developer"
}

resource "anthropic_federation_issuer" "github" {
  name       = "github-actions"
  issuer_url = "https://token.actions.githubusercontent.com"
}
```

Sign in with `ant auth login --profile admin --scope org:admin` before applying. Import the issuer if your organization already has one.